A renewal date that falls a few days past a full month after upgrading to Claude Ultra has a specific cause: leftover value from the earlier plan was turned into additional days on the new one. The upgrade itself is billed at the new plan's full price. This handling applies to people who subscribed to Claude through Google Play.